Nesting the Claude API's OpenTelemetry spans beneath your service's spans is something each request opts into, since API spans start out in separate traces. The request has to bring your trace context along. That context can also suppress output: if it marks the trace as not sampled, the request's span and its child spans are never emitted. The API reads all of this from the W3C `traceparent` header.